**Claude opens dozens of files to find one function**

Priya maintains a billing service inside a repository with millions of lines. Whenever she asks Claude Code where `applyDiscount` is defined or who calls it, she watches a long string of grep calls and file reads, and the conversation fills with code unrelated to her task.

A code intelligence plugin for Claude Code fits her problem. In a large codebase, locating a symbol's definition or its uses by scanning the tree can cost many reads and searches. The plugin connects Claude to a language server, so Claude can jump straight to a definition, find references, and surface type errors directly.

Priya installs the plugin for her language from the official plugin marketplace, which covers TypeScript, Python, Go, Rust, and other common languages. Her machine also needs that language's language server binary.